The `google-ads` skill belongs to Google Ads by Markifact, Markifact's plugin in the Claude marketplace, and it works with Google Ads through Markifact. Its listed uses include Google Ads reports, account audits, search term and wasted spend reviews, and keyword research. It is also used for changes to campaigns, ad groups, keywords, budgets and bids.